**Q: What does "Authenticated user has not permitted access to the targeted resource." mean from the Zoom API, and who has to fix it?**

This message accompanies Zoom error code `3001`, one of the `403 Forbidden` cases:

```json
{
  "code": 3001,
  "message": "Authenticated user has not permitted access to the targeted resource."
}
```

According to the common-errors reference in the partner-built Zoom plugin (Anthropic's `knowledge-work-plugins` repository), the cause is that the user hasn't authorized shared access permissions for your app. The reference's solution is to direct the user to Zoom's support article "Allowing Apps Access to Shared Access Permissions", at https://support.zoom.us/hc/en-us/articles/4413265586189.